**New to this: our platform team's model proxy for self-hosted Claude Managed Agents takes Vertex-style requests. Will the server detect that on its own?**

You have to declare it. When a self-hosted Claude Managed Agents server runs with `inference.provider: gateway`, the setting `inference.gateway.format` is required and has no default. It names the request format that the model gateway accepts, and it has three values: `bedrock-invoke`, `anthropic-messages`, and `vertex-raw-predict`. Ask the platform team to confirm the format, and for Vertex-style raw predict calls write:

```yaml
inference:
  provider: gateway
  gateway:
    format: vertex-raw-predict
```

The matching environment variable is `CMA_INFERENCE__GATEWAY__FORMAT`. The snippet shows only the format. The gateway URL, the model map, and the credential supplier are required as well.